Zero data retention eligibility carries over to requests that add a system instruction partway through a Claude conversation, though Covered Models are subject to restrictions. HIPAA readiness eligibility applies as well. Model choice is the narrower gate: not every Claude model accepts the feature, and an application on an unsupported one must either migrate to a supported model or rely on the top-level `system` field. The capability in question is mid-conversation system messages.